# Timeline of an `srt --control-fd` Run

Anthropic's Sandbox Runtime (`srt`) reads config updates, one JSON object per line, from a descriptor that the caller passes with `--control-fd`. A run such as `srt --control-fd 3 -- npm test` passes through these stages.

**Before the command runs.** The descriptor has to be readable and numbered 3 or above, because `0`-`2` are the standard streams. When `srt` cannot read it, the command is not run and `srt` exits with an error.

**Until the sandbox is up.** Nothing is read from the channel yet. Updates written this early wait there, and the starting config cannot overwrite them.

**During wrapping.** A waiting line may be read at this stage, in which case the command is wrapped with that config, filesystem rules included. Whether this happens depends on the length of the wrap (a deny glob over a large tree on Linux is long enough), so rules needed from the start belong in the settings file.

**At spawn.** The command gets no access to the channel. Its slot points at `/dev/null` on macOS and Linux, and on Windows it is handed only the three standard streams.

**While running.** A line that is not a valid config is reported on stderr and dropped, and the previous config stays in force. The text of the line goes to the debug log, not the terminal. Blank lines are ignored silently.

**If the channel fails or ends.** A channel that dies before delivering any update takes the command down with it. After an update has arrived, `srt` reports the failure and the command carries on under the config last applied. End of input is not an error, and the command keeps running under that last config.

**At exit.** `srt` exits with the wrapped command and does not wait for the writer to close the descriptor.